`thinking` and `redacted_thinking` are block types that can be part of an assistant message from the Claude API. After a tool call, the application sends that message back to continue the conversation, and these blocks in the latest assistant message have to return as they came. Altering them makes the request fail with a 400 `invalid_request_error` saying that the blocks "cannot be modified". The cause lies in the application's handling of the message before it is resent.